**What goes in the "AWS SSO role name" field for Claude Desktop on Bedrock? An IAM role ARN?**

No, it takes the name of an IAM Identity Center permission set. In Claude Desktop on 3P with Amazon Bedrock, this field is the key `inferenceBedrockSsoRoleName`, a string available since version 1.6259.0. It names the permission set that lets users run Claude in the AWS account you set in `inferenceBedrockSsoAccountId`, the 12-digit account ID assigned to users in IAM Identity Center. An example value is `BedrockInference`.

The key belongs to in-app AWS sign-in, where users sign in through IAM Identity Center inside the app with no AWS CLI. Set it together with `inferenceBedrockSsoStartUrl`, `inferenceBedrockSsoRegion` and `inferenceBedrockSsoAccountId`.